**Update length decides the block type**

A sentence or two is the dividing line for the status messages Claude Opus 5.6 produces while working as an agent. The opening plan and most messages within that length reach the application as ordinary `text` blocks. Anything longer travels in a different container, one that holds no text under default settings. That container is the progress-update `thinking` block, and an application needs the beta `"updates"` display option to see a summary in it.